A claude.ai subscription is the sign-in that Claude Code's built-in charts feature needs. If you search `/plugin` for the feature and find nothing, the way you signed in is one thing to check, along with your Claude Code version and your platform. The feature is a mod, meaning a plugin whose event handlers run inside Claude Code, and it supplies Claude with a chart-drawing tool. You search for it as `cc-plugin-easel` on the **Built-in** tab, or on the **Installed** tab before v2.1.333.